A postcard-printing service answers every order from a real-estate mailing agent with its own "bad credentials" message. The key is correct, and the host is allowed on both the credential and the environment. This printer reads its key from a form field in the request body.

On Claude Managed Agents, sandbox code holds only an opaque placeholder for an `environment_variable` vault credential. The real value is substituted as the request leaves, but only in the locations that `injection_location` enables. This credential has:

```json
{ "injection_location": { "header": true, "body": false } }
```

A placeholder in a disabled location is neither substituted nor stripped. The printer receives the literal placeholder string in the form field and rejects it with its own authentication error. A JSON body field would behave the same way. Enabling `body` on the credential lets the substitution happen there.